**Conversation privacy in Claude for Government**

The Claude for Government service sits between Claude Desktop and the model endpoint, and it gives Anthropic no view of what Claude Desktop users write or receive. Inference requests, the calls that ask the model for a reply, pass through the service without being retained. Request bodies and response bodies aren't logged. The chat transcripts themselves are saved on the user's workstation. This describes the desktop application; conversations from Claude for Government Web are documented separately as web app records.